A finance lead at a design agency compares an agent run's cost with the ceiling that the developer promised and finds it slightly over. The developer had set the ceiling to exactly the amount approved and assumed that it could never be passed.

The cap in the Claude Agent SDK, `max_budget_usd` in Python or `maxBudgetUsd` in TypeScript, is checked after the fact. Claude Code compares spend with it once model responses arrive, because each response's cost comes from the token usage that the API returns with it. The response that reaches the cap therefore still completes and counts toward `total_cost_usd`. Spend can pass the cap by up to the cost of that one response, plus anything that subagents still running at that moment spend before they stop. The developer should leave headroom by setting the cap below the approved amount.